Match footage takes minutes to analyze, so a football scouting app made that tool async on the Claude Messages API. Requests that worked last week now return 400 errors, although the main model supports async tools. The app also names backup models and a consulting model.

Those extra models are the place to look. The rule applies to any request that has the wait tool, a running result (a `tool_result` with `status: "running"`) or a late result (one sent afterward for the same call). In such a request, every model listed in `fallbacks` must support async tools, and so must the advisor tool's `model`. One that doesn't causes a 400 error.

Check each named model and replace or remove those without support. Moving the fallback logic into the app doesn't avoid the requirement: a model that you fall back to on the client side must support async tools too.